The final say over what a Claude Managed Agents agent is granted on an MCP server rests with that server's authorization server. You can ask for `tickets:read`, or for several scopes with spaces between them, and the server chooses. Asking for nothing is permitted, yet it has two possible outcomes: the server's default scope, or a refusal. For workload authorization grants (by-request beta, Claude API), the request lives in the optional `scope` field of the `wag` credential.